**Claude Code is heading in the wrong direction halfway through a task. If I stop it, do I lose everything it has done?**

No. Press `Esc` to stop the current response or tool call mid-turn, then redirect Claude. The work completed so far is kept. Any messages you had queued while Claude was working are sent next.

`Esc` behaves differently in three situations:

- With a dialog open, it closes the dialog.
- With a footer item selected, such as a row in the subagent panel below the prompt, it deselects that item and does not interrupt Claude.
- On a permission prompt, it declines the action, exactly as if you had chosen **No** without adding a comment.